**Q: Code review time. A colleague exposed our whole policy table to Claude as `get_all_policies()`. It works, so why would I push back?**

Every call to it dumps the full table into Claude's context, and you pay for all of it as input tokens even when the task concerns one claim. A narrow accessor returns only the needed record:

```
get_all_policies()      # broad data dump
get_policy(claim_id)    # narrow accessor
```

Where a tool really must return a list, give it `limit`, `fields` and `date_range` parameters so that Claude can bound the number of rows, the columns and the time window. Run your eval after the change, because narrower tools can lead to extra fetching turns, and what counts is cost per completed task.